`n` has a single valid value in the Claude API's OpenAI SDK compatibility layer: it must be exactly 1. Any other value returns a 400 error. The response side matches this rule, since the `choices[]` array always has a length of 1 when an OpenAI SDK calls Claude through the layer.